`read:rbac_groups` and `write:rbac_groups` are the group scopes for Enterprise Admin API keys. The first reads groups and their members. The second creates, renames and deletes groups, and adds and removes group members. The groups they act on belong to the parent organization, and the linked organizations under that parent share them, so these scopes can reach beyond the organization where a key is created.